**Sending Claude Platform CLI requests to Amazon Bedrock**

If you want the Claude Platform's official command-line tool, `ant`, to talk to Amazon Bedrock using your AWS credentials, tell it which region to use. Naming the region routes the CLI's requests to Bedrock there, with AWS signing. For example, this lists agents on Bedrock in `us-east-1`:

```sh
export ANTHROPIC_BEDROCK_REGION=us-east-1
ant beta:bedrock:agents list
```

There are two ways to supply the region: the `--bedrock-region` flag, or the `ANTHROPIC_BEDROCK_REGION` environment variable shown above.